**Self-test: Claude Enterprise MCP tunnel maintenance, with answers**

**1. A tunnel's page in claude.ai has no Connect tokens section. What does that indicate?**
It marks a research preview tunnel. The other signs are a **Beta** badge or **Beta token** on the page, and any one of the three is enough. Review the upgrade from research preview before applying the standard expiry and renewal procedures.

**2. A credential for that research preview tunnel has leaked. Does the upgrade come first?**
No. The response to a leaked tunnel credential precedes all other work, and research preview tunnels are no exception.

**3. A Docker Compose install using your own certificate authority (CA) has three hosts. After renewal, the first shows a new server certificate and the other two show the old one. Is renewal broken?**
This is the expected behavior. Only the first host renews, on the daily schedule from setup, and each new certificate must be copied to the added hosts.

**4. Which command shows the server certificate's expiry date on those hosts, and where does it run?**
Run it on each host, inside the install's deployment directory:

```bash
sudo openssl x509 -in data/tls.crt -noout -enddate
```

**5. A team wants to deploy a new route on a Helm install that has to operate at the tunnel client limit. What needs adjusting?**
New routes and settings are deployed by applying a change. On Helm, an install that must run at the tunnel client limit needs its rollout strategy changed.